**Attach failures caused by an agreement or a policy**

An organization's own policy can block an Admin API request that links a Google Cloud Storage bucket to a workspace. A policy requiring Anthropic Human Review is one example, and it must be changed before the attach, which otherwise fails with `workspace_policy_violation`. Organizations holding a Business Associate Agreement face a different step: they enable Enterprise Frontier Safeguards, which is in beta, from the Claude Console and tick the protected health information checkbox there. The error code that calls for this step is `baa_confirmation_required`.